**`BASH_DEFAULT_TIMEOUT_MS` and `BASH_MAX_TIMEOUT_MS` in Claude Code cloud environments**

`BASH_DEFAULT_TIMEOUT_MS` and `BASH_MAX_TIMEOUT_MS` raise the command timeouts for the sessions that run in a Claude Code cloud environment. Add them to that environment's environment variables. Both take a value in milliseconds. For example, this entry makes 10 minutes the default timeout for commands that Claude runs:

```
BASH_DEFAULT_TIMEOUT_MS=600000
```